The MCP Server Evaluation Guide in Anthropic's mcp-builder skill has the evaluation author verify answers by solving each task with the MCP server's tools, and it adds a reminder about how to organize that work. The tasks should be solved in parallel to avoid running out of context. Once they are solved, the author accumulates all the answers and makes changes to the evaluation file at the end.